The Dynatrace MCP Server, a Claude marketplace plugin for Dynatrace observability data that is now deprecated and no longer maintained, lists four tools with DQL in their names:

```
verify_dql
execute_dql
generate_dql_from_natural_language
explain_dql_in_natural_language
```

DQL is one of the two routes the listing names for accessing logs, metrics, problems and vulnerabilities, the other being Dynatrace Intelligence. These four sit among the 18 tools in the listing.